With the Claude API's bash tool, the tool definition is only part of the token bill. Claude names a shell command in a `tool_use` block, the application runs it, and whatever text comes back in the `tool_result` block uses tokens as well. Three sources account for this extra consumption: command output written to stdout or stderr, error messages, and the contents of large files. These costs come in addition to the input tokens that the definition itself adds to the request.